`ANTHROPIC_BASE_URL` is validated by both `cma-dispatcher serve` and `cma-dispatcher preflight`, the subcommands of the Claude Managed Agents dispatcher for Kubernetes, before any request is sent. They refuse a value that is not a URL with a host, or that has an `@` after a `/`, `?` or `#`, and they do not show the value. Inside a user name or password, write `/` as `%2F`, `?` as `%3F` and `#` as `%23`. After the host, write `@` as `%40`; `http://host/@tenant` is refused as written.